Quinbook, a Claude marketplace plugin for the quinbook ticketing system, includes a set of read tools, meaning tools that retrieve data from the system. They cover four kinds of records: slots, orders, coupons and contacts. The plugin, an MCP server exposing the quinbook API, also has a separate set of write tools.